**Q: I'd like my agent to start working on a fixed opening request without anyone typing it. Should I put that request in `prompt`? I'm using the TypeScript Agent SDK.**

Use `initialPrompt` for that. On an `AgentDefinition`, `prompt` is the agent's system prompt, while the optional `initialPrompt` string is submitted automatically as the first user turn. Note the condition: the auto-submission happens when the agent runs as the main thread agent.

```typescript
const auditor = {
  description: "Use this agent to audit dependencies",
  prompt: "You are a dependency auditor.",
  initialPrompt: "List the outdated packages in this repository."
};
```

When this agent runs as the main thread agent, the request about outdated packages becomes its first user message.